Two engineers on a grant-discovery product disagree about their research agent. One wants the frontier model turned up high; the other prefers a cheaper model at a middle setting. Anthropic measured both choices on DeepResearch Bench II, a rubric-graded research benchmark, using the Messages API.

On the 44 tasks that every setting answered and the judge fully graded, Claude Fable 5.2 at `high` effort, run before release, scored 1.9 points below Claude Opus 5.5 at `medium` (95% interval -3.6 to -0.2). It cost 2.9 times as much, $4.86 versus $1.68 per task.

The gap's size is uncertain. In follow-up runs with the same search setup, which cut queries over 120 characters, Fable 5.2 trailed by 0.9 points on 43 tasks. That interval, 1.0 above to 2.7 below, includes zero. Neither result shows a Fable 5.2 advantage, so Opus 5.5 at `medium` deserves a trial on their grant queries.